A `stop_reason` of `"refusal"` on a Claude API response means that Claude declined the request. The deployed ticket classification function in Anthropic's Python example tests for this value before any parsing and raises a `RuntimeError` when it appears, because a declined response has no complete text to parse. Here `message` is the result of `client.messages.create`.

```python
if message.stop_reason == "refusal":
    raise RuntimeError("Claude declined to classify this ticket.")
```